Taskrabbit Booking Assistance is a listing on the Claude marketplace, found at claude.com/marketplace/plugins/taskrabbit, with the tagline "Find & book local Taskrabbit services near you". It is a Taskrabbit MCP connector for Claude. Once added, it lets Claude check two things for the place where the user is located: whether a Taskrabbit service is available there, and what that service costs locally.